**How to run one-off tasks in ephemeral containers with the Claude Agent SDK for Python**

Session patterns for hosting the Claude Agent SDK are chosen by comparing a container's lifetime with the sessions it serves. In the ephemeral pattern, a container exists for a single user task and is destroyed once the task completes, though the user may interact with the AI until then. It suits one-off work such as translating a document, transforming media, extracting invoices and receipts, or investigating and fixing a bug.

**1. Write a one-shot entrypoint.** It reads the task from the `TASK_PROMPT` environment variable, calls the SDK, and exits.

```python
import asyncio
import os

from claude_agent_sdk import ClaudeAgentOptions, query


async def main():
    try:
        async for message in query(
            prompt=os.environ["TASK_PROMPT"],
            options=ClaudeAgentOptions(max_turns=20),
        ):
            print(message)
    except Exception as error:
        print(f"query() raised: {error}")


asyncio.run(main())
```

**2. Know the two outcomes of the turn limit.** `max_turns=20` caps the task at 20 turns. A task that finishes within the cap yields a result message whose `subtype` is `success`. A task that reaches the cap yields a result message with the `subtype` `error_max_turns`, and `query()` then raises an error. The `try` block above is there for containers that need to exit cleanly in that case.

**3. Start a container per task.** Set `TASK_PROMPT` for each new container, and destroy the container when the task completes.

**4. Pick a place to run it.** Deployable code for local Docker, Modal, and Kubernetes is in Anthropic's hosting cookbook, in the GitHub repository `anthropics/claude-cookbooks`.